Jonas maintains his company's Claude Code plugin marketplace in a git repository that his team reaches over SSH. He wants to send coworkers a link that opens one plugin's install step in VS Code, and he needs to know how to tell the link where the marketplace lives.

The Claude Code VS Code extension's `install-plugin` URL has a `marketplace` query parameter for that. It takes the marketplace's source, and three forms are accepted: a GitHub `owner/repo`, an `https://` URL, or a git SSH address like `git@github.com:owner/repo.git`. The marketplace's name is not accepted. Jonas starts from this link, which uses the `owner/repo` form:

```text
vscode://anthropic.claude-code/install-plugin?plugin=code-review&marketplace=anthropics/claude-plugins-official
```

He replaces `anthropics/claude-plugins-official` with his SSH address and `code-review` with his plugin's listed name.